**Code review: a thread inventory that breaks on inline agents (Python)**

The function below summarizes thread objects, parsed as dicts, from a Claude Managed Agents (beta) session that uses both roster delegation and dynamic workflows. `archive_thread` is the team's own helper.

```python
def inventory(threads, predefined_ids):
    rows = []
    for t in threads:
        agent_id = t["agent"]["id"]
        rows.append((agent_id, agent_id in predefined_ids))
        if t["status"] == "idle":
            archive_thread(t)
    return rows
```

**Line 4 raises `KeyError`.** An agent that the workflow defines itself appears with `type: "inline"` and has no `id`, `version` or `multiagent`. It shows the `name`, `description` and `system` the workflow gave it, and its other fields are what it runs with.

**The membership test is unreliable.** For an agent in `workflows.predefined_agents`, `agent` is that agent's snapshot, just as on a roster agent's delegated thread. Only `workflow_run_id` separates the two. It is set on every run thread and on the `session.thread_created` event announcing it, and is `null` on all other threads and their `session.thread_created` events.

**Drop the archive call for run threads.** The server archives each one by the end of its run at the latest, sometimes as soon as it returns its result or the run is finished with it, leaving status `terminated`. While the run is open, a client's attempt gets a 400 whose `error.details.error_code` is `"workflow_run_open"`, except for a thread the server already archived.

```python
def inventory(threads):
    by_run = {}
    for t in threads:
        agent = t["agent"]
        inline = agent.get("type") == "inline"
        label = agent["name"] if inline else agent["id"]
        by_run.setdefault(t["workflow_run_id"], []).append(label)
    return by_run  # key None holds threads outside any run
```